**The supervisor and a background session's settings (Claude Code)**

The supervisor is the Claude Code process that hosts background sessions, which are full conversations that keep running without a terminal attached. It can stop a session's process and restart it later. The restarted session keeps the permission mode, model, and effort you chose for it, plus the configuration flags it carries. A change made partway through the conversation with `/model` or `/effort` also survives. Background sessions are managed from agent view, which is in research preview.